`environment_id` is the Python SDK parameter that tells a new Claude Managed Agents (beta) session which environment to use. An environment is the sandbox configuration where the agent runs. The parameter takes the environment's ID as a string and is passed when the session is created, alongside `agent`. Below, `agent` and `environment` are objects created earlier.

```python
session = client.beta.sessions.create(
    agent=agent.id,
    environment_id=environment.id,
)
```